A finance controller reviewing the company's model bill learns that the training team wrote a long paragraph of explanation for each of 180 skills. Most staff use only a few of them, so she assumed the text cost nothing.

The company deploys Claude for M365, the Claude Office add-ins, through a third-party platform, and these are admin-provisioned skills returned in the `skills` array of a bootstrap endpoint, the service the add-in calls for configuration. With each request, the add-in sends the model the name and `description` of every skill that it keeps. Long descriptions therefore add to the size and cost of each request.

The training team should cut each `description` down to something short. The skill files themselves should also stay small, for a different reason: the add-in holds every skill that it loads in memory.